Vim bindings for text input were added to Claude Code in version 0.2.34, released on April 2, 2025. They let a user type and edit input with the keys of the Vim editor. At that release there were two ways to enable them: the `/vim` slash command or the `/config` slash command.

```
/vim
```